A link printed by a `bash` command, returned by an MCP tool, or written by Claude itself does not qualify for fetching on Claude Managed Agents (beta), and output from the other sandbox tools is treated likewise. The same link would qualify as a search result's address, as a full URL in the text of a previously fetched non-PDF page, or in the result of a directly called custom tool that isn't marked `is_error: true`. These distinctions determine which tool-supplied URLs `web_fetch` can open.